The AI Fluency Framework, taught in the Claude Academy course "AI Fluency: Framework Foundations," is made up of four competencies for working with AI such as Claude. They are Delegation, Description, Discernment and Diligence. Diligence is the final competency, and the course turns to it in the lesson that follows the hands-on project built around the Description-Discernment loop.